`example.com` is the correct form for an entry in `allowed_domains` or `blocked_domains`, the lists that control which domains the Claude API's web tools can reach. The HTTP or HTTPS scheme is left off, so `https://example.com` should not be written. Such an entry includes subdomains automatically and therefore covers `docs.example.com`. An entry that names a specific subdomain is narrower: `docs.example.com` limits results to that subdomain and returns nothing from `example.com` or `api.example.com`.